Someone maintaining a spreadsheet-import library splits an audit across several Claude workers and reuses the main agent's general-purpose instructions for all of them. Nothing tells a worker that it owns only one piece, or how to finish. Anthropic's orchestration mode example (Python, `claude-opus-5-6`) gives subagents a dedicated system prompt, passed as `system=subagent_system` on each request:

```python
subagent_system = (
    "You are one agent in a larger parallel fan-out, assigned a single subtask. "
    "Investigate it directly, using bash to check facts rather than guessing, and finish "
    "by calling report_findings exactly once. Return findings, not narration."
)
```

The prompt sets the worker's place in a larger parallel job, asks for facts checked with the bash tool, names the exit, and asks for findings over storytelling. `report_findings` is a custom tool that takes a `summary` and a `findings` array. The subtask itself arrives as the first user message.